**Per-server OAuth Settings in the MCP Inspector**

**OAuth Settings**, part of a server's Server Settings in the MCP Inspector web client, includes:

- client ID and secret
- **Redirect URI**, read-only, for copying into a pre-registered client; it follows the origin you opened the Inspector at and the callback path
- **Scopes**, separated by spaces
- **Request refresh token**
- **Send scope on token refresh**
- **Use DPoP (sender-constrained tokens)**
- **Revoke tokens on clear**
- additional authorization parameters
- overrides for the authorization URL and the token URL